**Q: Is there a write-up of why the commerce-agents repo is designed the way it is?**

Yes. The blog post "The anatomy of effective commerce agents", at claude.com/blog/the-anatomy-of-effective-commerce-agents, explains the design decisions behind the anthropics/commerce-agents repository. That repository holds two agents built on Claude, a shopping agent for a business's customers and a merchant agent for its back-office staff, and the post is the place to read the reasoning behind how they were built. For customer stories, or to talk to sales, the repository points instead to claude.com/solutions/commerce.